**Local MCP servers under the HIPAA configuration**

Local MCP servers are servers that a member configures on their own computer to connect Claude to other tools. In a Claude Enterprise organization with the HIPAA configuration applied, the setting that brings local Claude Code and Cowork under Anthropic's Business Associate Agreement (BAA), they are available unless managed settings or the Claude Desktop policy turn them off. The BAA does not cover them, so protected health information (PHI) must be kept out of them.